**Q: Our Zoom React Native app had been starting host meetings fine, and now the start call comes back with a failure code from the native side. A teammate thinks the token went stale. Could that do it?**

Your teammate's theory fits. The Zoom partner-built plugin in Anthropic's knowledge-work-plugins repository covers this in its React Native start-meeting example, which says that a missing or expired ZAK returns a native start failure code. The ZAK is the token passed as `zoomAccessToken` to `zoom.startMeeting` in the Zoom Meeting SDK React Native wrapper, `@zoom/meetingsdk-react-native`. Because the example ties that outcome to both conditions, check two things: that a ZAK is actually being passed in `zoomAccessToken`, and that it has not expired.